**Q: Our organization requires approval for every new artifact. My unattended Claude Code session had an artifact refused without ever showing a prompt. Is that expected?**

It is expected. Claude Code 2.1.327 (November 17, 2026) made two changes for organizations that require approval of each new artifact. Sessions with nobody to ask now refuse a new artifact at once, with no permission prompt, which is what you saw. Also, an artifact that only a plugin created or allowed can be refused.

A third change in that release concerned the Artifact tool itself: it began refusing calls once settings turn Artifacts off, and this reaches sessions that are already running.